**Where does the region go for `bedrock-mantle`?**

When PHP code talks to Claude on Amazon Bedrock through `bedrock-mantle`, the AWS region is given at the moment the client object is built. It travels as a named argument, so the parameter name appears in the call before the value:

```php
$bedrock = new Anthropic\Bedrock\MantleClient(awsRegion: $myAwsRegion);
```

`$myAwsRegion` is a placeholder for the application's own value. In the Anthropic PHP SDK the parameter is called `awsRegion`, and the class that takes it is `Anthropic\Bedrock\MantleClient`.